**Matching values to field names in a listed vault credential**

Two identifiers appear on the sample credential that Anthropic shows for the Claude API's beta List Credentials endpoint (`GET /v1/vaults/{vault_id}/credentials`). The value `vcrd_011CZkZEMt8gZan2iYPQfSkw` is the credential's `id`, and `vlt_011CZkZDLs7fYzm1hXNPeRjv` is its `vault_id`. The label "Example credential" is in `display_name`. The object `{"environment": "production"}` is in `metadata`. The timestamp `2026-03-15T10:00:00Z` fills both `created_at` and `updated_at`, while `archived_at` holds null. A nested `auth` object is also present, and the string `"vault_credential"` is the object's `type`.

```json
"type": "vault_credential"
```